An engineer at a video game studio automates the setup of a new environment. Her script loads the studio's network ranges into Claude Platform, and she wants its last step to begin blocking all other addresses. She searches for a field that flips that switch.

No such field exists. The Admin API's IP allowlist endpoints, which are in beta under the header `anthropic-beta: admin-ip-allowlist-2026-10-22`, read and replace the list of ranges, but they can't turn the allowlist on or off. A person who manages the allowlist, such as an admin or owner, does that in settings.

The list that her script writes is the same one shown on the settings page in the Claude Console or claude.ai. The workable order is to have the script write the ranges, and then have an admin or owner turn on the allowlist in settings.